To let a user click through from the agent's answer to an email, Anthropic's email-agent demo relies on a fixed reference syntax that is clickable in its UI. A made-up instance is `[email:<abc123@example.com>]`, where the angle brackets around the message ID are kept. The output formatting guidelines in `email-agent/agent/CLAUDE.MD`, in the anthropics/claude-agent-sdk-demos repository, name this pattern as:

```
[email:MESSAGE_ID]
```